Someone who runs an MCP server or an MCP App on Alpic.ai and needs to debug a deployment, look at analytics or manage their projects can find an entry for that work in the Claude marketplace. That entry is called Alpic. It covers servers and apps hosted with Alpic.ai, and its page offers an "Add to Claude" link for bringing it into Claude.